**Setup script failures from missing paths and Ubuntu differences**

The setup script of a Claude Code cloud session runs against a fresh clone of the repository, and it fails when it exits with a non-zero status. Besides package registries blocked by the network access level, two causes are common. First, the script may reference a file or path that doesn't exist in a fresh clone. Second, a command that works on your local machine may need a different invocation on Ubuntu. Both are worth checking when a script behaves locally but fails in the cloud.